**Q: If I study with Kuliko AI through Claude, does it keep track of how I'm doing, and where does my material live?**

Kuliko says that it does keep track. According to the Kuliko AI listing in the Claude marketplace, the product adapts to your learning, follows your progress and helps you concentrate on what you need to practice next. Your subjects, study materials and progress remain tied to your Kuliko account, which Kuliko says makes them "always available wherever you learn." The listing also says that every subject can be organized in a single study library, so a biology course and interview preparation could sit in the same place.